`--web` on `ant beta:sessions connect <session-id>` makes Anthropic's `ant` CLI serve the Console's session viewer for a Claude Managed Agents session. The viewer comes from a local server on `127.0.0.1`. The CLI prints the URL and opens the browser, unless `--no-browser` is passed to skip the opening step. The server runs until Ctrl+C.

```sh
ant beta:sessions connect sesn_011CZkZAtmR3yMPDzynEDxu7 --web
```